Quality verdicts in a measured latency search on a Claude API workload come in three kinds: a configuration (one combination of model, effort and thinking) clears the quality bar, misses it, or is undecided. When its point estimate is within the noise of the bar, above or below, it gets another pass before any call is made. Noise is the gap between two side-by-side runs of the current setup. An estimate still inside the noise after that pass is reported as undecided.